**"AI Fluency": is there an actual definition, or is it just a buzzword?**

There is a definition. Claude Academy's course AI Fluency for Students defines AI Fluency as using AI effectively, efficiently, ethically, and safely. All four qualities belong to the term, so getting results quickly covers only part of it, and ethics and safety count alongside effectiveness and efficiency. The definition appears in the video of the opening lesson, "Welcome to AI Fluency for students". That lesson adds that fluency goes beyond prompts and tools, and that a fluent person makes thoughtful decisions about what to automate and what not to automate.